One turn in a Claude API conversation may need more reasoning than the rest, or less, and you may want to handle that without altering the cached prompt. Under adaptive thinking, where Claude determines how much to think on each request, a closing line in that turn's user message does the job. Finish the message with `Answer directly without deliberating.` to discourage thinking, or with `Please think hard before responding.` to encourage it.